**Q: I'm a developer and I usually work with GraphQL. What does the Shopify plugin for Claude offer on that side, beyond tools like create-product and list-orders?**

The Shopify plugin for Claude includes four GraphQL tools:

- `graphql_schema`
- `graphql_query`
- `graphql_mutation`
- `validate_graphql_codeblocks`

Their names point to the schema, queries, mutations and the validation of GraphQL code blocks. All four use underscores, as do `search_products` and `search_collections`, while the plugin's other tools, including `create-product` and `list-orders`, use hyphens. The GraphQL tools close out the list of 24 tools on the plugin's Claude marketplace page, claude.com/marketplace/plugins/shopify.